Model lifecycle dates for Claude are not uniform across platforms:

- Microsoft Foundry follows the Claude API lifecycle schedule.
- Claude Platform on AWS follows Anthropic's first-party model lifecycle.
- Amazon Bedrock sets its own lifecycle dates.
- Claude Models on Google Cloud (Google managed) sets its own lifecycle dates as well.